Answering a customer's question from a company's policy FAQ is the task that the Claude Cookbook's synthetic test data recipe (Python) uses to demonstrate test case generation. The prompt casts Claude as a support bot and places each changing input inside its own pair of tags. The FAQ goes in `<documents>{{DOCUMENTS}}</documents>`, and the query goes in `<question>{{QUESTION}}</question>`. Between them sits the instruction "Please respond to this customer support question using details from the policies:". This is the Acme Corporation example, stored in the variable `prompt_template` as a stand-in for a template of your own.